**Matching a column against a regular expression**

A regex filter has to be rewritten when a query moves between warehouses. MySQL uses `REGEXP` and Databricks/Spark SQL uses `RLIKE`. PostgreSQL and Redshift write `col ~ 'pattern'`. Snowflake calls `REGEXP_LIKE(col, 'pattern')`, and BigQuery calls `REGEXP_CONTAINS(col, r'pattern')`, with an `r` before the quoted pattern. Matching with `LIKE` is available in every one of these dialects. The list is given in `references/sql-dialects.md`, a file of the data-context-extractor skill in the data plugin of Anthropic's knowledge-work-plugins repository.